Two engineers share a bus route optimizer that runs on Claude Opus 4.6 (`claude-opus-4-6`). Both want the model to reason through transfers before replying. One wants to name a token count for that reasoning, and the other wants the model to judge for itself.

Either request is valid here. Claude Opus 4.6 and Claude Sonnet 4.6 (`claude-sonnet-4-6`) keep thinking off until the Messages API request sets `thinking`, and they accept two forms:

* Adaptive thinking, `thinking: {"type": "adaptive"}`, where Claude determines when and how much to think, and the `effort` parameter in `output_config` steers depth.
* Manual extended thinking, `thinking: {"type": "enabled", "budget_tokens": N}`, the legacy mechanism, where `N` is a target for thinking tokens.

An upgrade plan can settle the argument. On Claude 4.7 and later models, manual extended thinking is unsupported and returns a 400 error.